# Design Note: From Async Tools (#1391) to a General MCP Task Primitive

**Status.** This note covers a choice made in SEP-1686 (Tasks), a Model Context Protocol (MCP) proposal created 2025-10-20. The SEP is Final and records the experimental tasks feature of the `2025-11-25` specification as accepted. The current specification is the authority on present requirements.

**Problem.** Some requests run long enough that a client wants to call now and fetch the result later.

**Rejected design.** Proposal #1391, an earlier version of the SEP, addressed tool calls only. It had three parts:

- An `invocationMode` field on each tool definition, marking the tool as synchronous, asynchronous or both.
- Dedicated fields in the tool call request and response structures.
- Server-side capability declarations announcing support for async tool execution.

**Reasons for rejection.** The design would have met the immediate need for long-running tool calls, but it had three weaknesses.

1. Its scope was too narrow. Reading a resource can be expensive, a prompt can require complex processing, and a sampling request may involve a lengthy user interaction. A separate async pattern for each of these would have fragmented the protocol and produced inconsistent implementations.
2. Its complexity spread through every layer of the stack. Capability negotiation and version handling grew harder, servers had to filter tool lists by client capability, and SDKs had to handle sync and async tools with different invocation patterns.
3. It left deferred result retrieval unsolved for the other MCP request types.

**Accepted design.** SEP-1686 defined a task primitive that augments any request and is queried through a task ID. This gave the whole protocol one consistent pattern for retrieving results later, and it could extend to future protocol messages and to features such as subtasks.